A `_PLANNING.md` blueprint containing entity mapping and architecture is the output when Claude's DataHub Skills plugin plans a new DataHub connector. Before that file is generated, the source system is classified and then researched, and the research can be done inline or handed to a dedicated agent. The skill in the plugin responsible for this planning work is named `datahub-connector-planning`.